**Q: I'm running a workshop where everyone pastes Claude Platform documentation samples into a terminal. What's the minimum setup if each person brings their own key?**

A: Have each attendee set the `ANTHROPIC_API_KEY` environment variable to their Developer API key. SDK samples, CLI samples, and cURL samples that send the `x-api-key` header all read that variable, so they run unedited.

Check each key's scope beforehand. A key scoped to the organization works in several workspaces, so every Claude API sample run with it must also name a workspace in the `anthropic-workspace-id` header. A key scoped to one workspace doesn't need that. Also watch for cURL samples that use CLI sign-in: their `Authorization` line has to become `Authorization: Bearer $ANTHROPIC_API_KEY`.